HIPAA status for vaults in Claude Managed Agents (beta) is "Not eligible." Vaults let a developer register an end user's third-party credentials once and reference them when creating sessions. The status is not particular to them, because the same HIPAA ineligibility applies to all Managed Agents sub-features.